# Specification: a support tool with an overview panel and an agent panel

The tool displays a multiagent session of Claude Managed Agents (beta). Its backend uses the Python SDK. Each agent runs in its own session thread, and the session-level event stream is known as the primary thread.

**Overview panel.** It reads the primary stream. Whenever `agent.thread_message_received` appears there, a subagent has sent the primary thread's agent a report or a question. The panel shows `from_agent_name` as the heading and `content` as the body, and it links to the agent panel through `from_session_thread_id`.

**Agent panel, history tab.** It calls `client.beta.sessions.threads.events.list(thread.id, session_id=session.id)` and renders one row per past event from `type` and `processed_at`.

**Agent panel, live tab.** It opens the thread's stream, passing the thread ID positionally and `session_id` by keyword, just as the list call does. Text blocks of agent messages are displayed, and reading ends when the agent goes idle.

```python
with client.beta.sessions.threads.events.stream(
    thread.id,
    session_id=session.id,
) as stream:
    for event in stream:
        match event.type:
            case "agent.message":
                for block in event.content:
                    if block.type == "text":
                        print(block.text, end="")
            case "session.thread_status_idle":
                break
```

The stream starts at the moment of connection and replays nothing, which is why the history tab exists.

**Planned addition: text previews.** To show a subagent's words while the model is still generating them, the live tab's connection to `/v1/sessions/{session_id}/threads/{thread_id}/stream` must include `event_deltas[]`, a parameter that the session-level stream accepts as well. Setting it on the overview panel's connection would not serve this purpose. Each connection previews the single thread it reads, and a child's previews never reach the session-level stream.